**Which block type should I filter on to spot files that an Agent Skill created?**

Filter `response.content` for `bash_code_execution_tool_result`. The name comes from how Skills run on the Claude Messages API: the code execution tool executes a Skill's code through its Bash sub-tool, so the results come back in Bash-named blocks even when the Skill is `docx` or `pdf`. Within such a block, generated files show up as `bash_code_execution_output` items, which carry the `file_id` you need for a Files API download. A first pass in Python:

```python
bash_blocks = [
    block for block in response.content
    if block.type == "bash_code_execution_tool_result"
]
```

Before reading the items at `block.content.content`, check that `block.content.type` equals `bash_code_execution_result`. These are the result types that current code execution tool versions return.